**We're a small team and I'd love something like Anthropic's on-call Claude, but I'm worried it's a multi-week project. Is there a starting point?**

Anthropic's Continuous Integration team said its own Claude Tag on-call setup took "hours, not days," according to engineer Sachin Malhotra's article of August 18, 2026. The team also created a generalized on-call setup kit on GitHub to help others start with a similar agent. The kit transforms your team's own incident history into triage playbooks. It leaves you with a read-only Claude in your incident channel that diagnoses, escalates and learns. To see it before using your own incidents, you can watch it run against a fictional team's history in about ten minutes.